The CSV fallback in the tax-season-organizer skill, part of Anthropic's small-business plugin, gives one export path each for PayPal and Stripe. Claude asks the user for these files if any connector is unavailable. In PayPal, the transaction history is exported through Activity → Download → CSV. In Stripe, the payout report is exported through Dashboard → Payouts → Export.